Before Friday's release, the developer of a ski-conditions reporting app wants a checklist for trying out new-account creation through the app's Claude connector. An earlier attempt used a teammate's account and never looked like a first visit.

Checking connector sign-up, part of signing in with Claude (a beta service whose behavior can change), starts with deploying your changes to your test server. Then prepare two things:

* **A browser that isn't logged in to your product.** A server may send a logged-in person straight to its permission screen, the page for allowing Claude access, which skips the steps under test.
* **A suitable Claude account.** It has to be on the test app's **Test users** list, and its email address must have no account on the test server.

With both ready, add the test server to Claude as a custom connector from that account and connect it.